The MCP Apps extension specification, which defines interactive user interfaces over the Model Context Protocol (MCP), had its initial stable version published on 2026-01-26. Two days later, on 2026-01-28, SEP-1865 was marked Final. SEP-1865 is the foundational proposal for MCP Apps, so the stable specification came out shortly before the proposal behind it reached Final status.